**Context window data for the Claude Code status line**

Calculating an accurate context window percentage for Claude Code's status line became possible after two releases changed the status line input. First, Claude Code 2.0.65 put context window information into that input. Then Claude Code 2.0.70 supplied the field that the changelog credits with enabling accurate percentage calculations, which is named `current_usage`.